Unsaved work in a CAD model would travel into any copy made by save-as, so Claude is told to stop when it finds such changes and to leave saving or discarding them to the user. That check is one item in a read-only survey of the prior model that also captures its name, document reference, version number, named bodies and sketches, and its parameters, with the geometry-driving ones identified per `parametric-check.md`. This survey is the first step of the procedure in `adapt-prior-model.md`, from the Claude for Manufacturing plugin.